Signing an Apple Watch in to Claude by way of the Claude app on the user's iPhone leaves an entry in the compliance activity feed, which the Claude API returns from `GET /v1/compliance/activities`. Someone reviewing an organization's sign-in events can recognize these successful watch sign-ins by their own activity type. That type is `apple_watch_login_succeeded`, and the matching object in the response's `data` array is called `AppleWatchLoginSucceeded`.